**Q: So in a multi-slide strip profile, every slide has to repeat the four-quadrant grid, yes?**

No. The fsi-strip-profile skill in the investment-banking plugin of Anthropic's anthropics/financial-services repository defines the four-quadrant layout for the first page. Pages after that are free-form. Claude can use two columns split 40/60 or 50/50, a chart that fills the slide, or a sidebar layout.

Two expectations still apply to those later pages. Each one elaborates on content from the first page, and typography and color scheme stay consistent throughout. The skill also suggests an order for them: Products/Market first, then Financial Analysis, then Leadership.